**The Google Search Console by Markifact plugin shows "Verified" in the Claude marketplace. Who verified what?**

Anthropic verified the identity of the developer. "Verified" is the plugin's developer tier, and the Claude marketplace explains the label in one sentence: "Verified plugins come from developers whose identity Anthropic has verified." For Google Search Console by Markifact, the developer is Markifact, so the badge tells you that Markifact is a developer whose identity Anthropic has verified. The definition, as worded, concerns who made the plugin.